Session outcomes and Dreams are two hosted Claude Managed Agents features that a self-hosted Claude Managed Agents server doesn't offer, and they fail with different errors. Defining a session outcome returns a `400` error, so describe the task in a `user.message` event instead. Dreams requests return a `404` error, so remove those calls from your client.